**I'm estimating a ticket to port our desktop automation agent from Claude Sonnet 5 to Claude Opus 5.6. Which parts of the code does it touch?**

Budget for two places: the Messages API request and the loop that executes Claude's actions.

In the request, declare the computer use toolset `computer_toolset_20260801` and drop the beta header that the earlier tool version used.

The loop needs three changes. Claude Opus 5.6 can send several actions at once, so process every `tool_use` block in the turn. Get the action from the block's `name` (C# and Go: `Name`), not from `input.action`. Copy each block's `toolset_name` (Java and PHP: `toolsetName`; C# and Go: `ToolsetName`) onto the result that answers it. These are the core steps, and the migration from `computer_20251124` includes further changes beyond them.